**Additional directories in multi-repository sessions**

An additional directory is how a Claude Code self-hosted runner passes each repository to Claude Code when a session has several. Each repository's `CLAUDE.md` loads wherever the session starts. Outside a project thread, each repository's skills load too, while project threads load no repository skills. One exception concerns PR Steward sessions, where Claude Code loads no `CLAUDE.md` from the runner's checkout. Self-hosted environments, which run cloud sessions on your infrastructure, are in public beta on Team and Enterprise plans.